**We already run our own config pipeline. Should Claude Tag go through Terraform anyway?**

*Question: My team has a homegrown pipeline that pushes config from git to our services, and nobody here uses Terraform. Is adopting it the expected way to manage Claude's Slack settings?*

You don't need to adopt it. A team that runs its own pipeline should sync Claude Tag settings from version control with the Claude Tag API instead.

Terraform, a tool that manages systems from configuration files, fits when your other configuration already lives there and you want to review a plan before Claude's settings change in Slack. Anthropic's `anthropic_beta_claude_tag_*` Terraform resources call that same Claude Tag API, which is in beta and open to Claude Enterprise organizations only.